Losing the prompt cache partway through a Claude Sonnet 5.5 conversation is the expected result of sending a different top-level `effort` value than the previous request used. To shift how much the model thinks while retaining the cache, make the switch inside the conversation with the beta per-message effort feature. Two conditions apply. The request must use adaptive thinking, since `thinking: {"type": "between_tools"}` makes such a change fail with a 400 error. The new level is also lasting: every subsequent turn runs at it until another per-message change takes over.